The Finish step is the last step of the Claude for Government tenant setup wizard. It displays a readiness checklist, and that checklist is live: it reflects the tenant's current state. One item to read carefully is **Connect single sign-on**, which is not required, although members can't sign in until it is connected. The meaning of the individual checks is explained on the Readiness page.